**Q: What would I actually do day to day with the Productive connector for Claude? A few concrete examples would help.**

Productive's listing on the Claude marketplace gives four examples: asking about your open tasks, logging time against a project, checking where a budget stands, and drafting a page. Productive is an agency management platform, and according to the listing the connector gives Claude secure access to your Productive workspace so that you can get answers and get work done without switching tabs. The examples mix questions with actions. Asking about open tasks and checking a budget retrieve information, while logging time and drafting a page produce something new.